During debugging, a developer may find that outputs from `claude-opus-5` (Claude Opus 5) differ a little from before, although the model ID in the code was never edited. A silent change of weights is not the explanation, since the weights for a given Claude model ID do not change. The surrounding systems can change, and they include the sampling logic, the request router and the safety classifiers. For a previously stable ID, the most likely cause of the difference is an update to this serving infrastructure.